Before the earliest Claude API call that should show up in a trace, a Go program using the Anthropic SDK must already have its OpenTelemetry tracer provider (the object that creates spans) registered. That is one of two registrations made through the `otel` package. The other installs a propagator, which OpenTelemetry for Go lacks by default and which the SDK needs in order to send a `traceparent` header. The calls are `otel.SetTracerProvider` and `otel.SetTextMapPropagator`:

```go
otel.SetTracerProvider(provider)
otel.SetTextMapPropagator(propagation.TraceContext{})
```